**Out of habit I wrote `stream, err := client.Messages.Batches.ResultsStreaming(...)`. Doesn't it return an error like other Go calls?**

It returns only the stream. In the Claude Go SDK, `ResultsStreaming` reads the results of a Message Batches API batch, and any failure is reported through `stream.Err()`, which you check after the loop ends.

```go
stream := client.Messages.Batches.ResultsStreaming(ctx, batch.ID, anthropic.MessageBatchResultsParams{})
defer stream.Close()
for stream.Next() {
    result := stream.Current()
    fmt.Println(result.CustomID)
}
if err := stream.Err(); err != nil {
    log.Fatal(err)
}
```

`stream.Next()` advances to the next result, `stream.Current()` returns it, and `defer stream.Close()` closes the stream when the function returns. Keep the final check: leaving the loop doesn't tell you whether the stream finished or failed, and `stream.Err()` does.